Salon owners write to an appointment scheduling software company about everything from forgotten logins to calendar sync. The developer is setting up ticket routing on the Claude API and has brainstormed only "bug" and "billing," which plainly leaves gaps.

Claude routes well when it has well-defined user intent categories, meaning labels for what the customer wants. These twelve top-level examples give the developer something broader to work from:

1. Technical issue
2. Account management
3. Product information
4. User guidance
5. Feedback
6. Order-related
7. Service request
8. Security concerns
9. Compliance and legal
10. Emergency support
11. Training and education
12. Integration and API

They are examples, so the developer can compare them with real salon messages. A forgotten login falls under account management, a calendar sync question under integration and API, and a request for a staff workshop under training and education.